Getting an upstream event to an MCP (Model Context Protocol) client and getting that event into the model are two separate problems. The Events extension, SEP-3415 (created 2026-10-05), handles subscription and delivery, and treats the hand-off to the LLM as an application-layer matter for the client. The question of how a server-pushed event re-enters the LLM is taken up by a complementary proposal, SEP-2495, named Event-Driven Tool Invocation.